**Fast Claude Opus 5.5 on Foundry without the `speed` field**

Agents on a self-hosted Claude Managed Agents server that uses `foundry` get fast mode for Claude Opus 5.5 by choosing a dedicated, higher-priced model, and they leave `speed` (C#, Go: `Speed`) out. Before agents can use it, the model needs a Microsoft Foundry deployment with a matching name and this entry in the settings file, followed by applying the change:

```yaml
models:
  settings:
    claude-opus-5-5-fast: {}
```

The name for the deployment, the settings key and each agent's model is `claude-opus-5-5-fast`.